**An old tutorial taught me to open the assistant's reply with `{` to get JSON. Does that trick carry over to Claude Sonnet 5.6?**

That technique is called prefill: the conversation ends with a partly written assistant turn. Code written for Claude Sonnet 4.5, Claude Sonnet 4 or Claude Haiku 4.5 may rely on it, but Claude Sonnet 5.6 answers with a 400 error:

```text
This model does not support assistant message prefill. The conversation must end with a user message.
```

Since your prefill controlled the output format, replace it with structured outputs, where you supply a schema for the response. Update your schema keywords and your response handling as part of that change. When the job is classification, tools with enum fields are an alternative.